**Q: What does Adobe CX Enterprise Coworker claim about governance?**

The Claude marketplace listing for Adobe CX Enterprise Coworker addresses governance in one sentence: "Built with enterprise governance and context, it delivers trusted assistance at scale." That sentence makes two claims. The first concerns how the plugin is built, namely with enterprise governance and context. The second concerns what it delivers, which the listing calls trusted assistance at scale. Both are the listing's characterization of the plugin, which serves marketers and business practitioners working in natural language across Adobe CX Enterprise. Separately, the listing tells users to include personal data in prompts only when it is necessary and they have the right to use it.